During a design review at a warehouse-robotics firm, an engineer asks which identity touches the company's bucket when Anthropic works in it, and whether outside callers need direct storage permissions.

With customer-owned storage on Amazon S3, a feature of Enterprise Frontier Safeguards (EFS, in beta on Claude Platform), they don't. IAM roles in Anthropic's AWS account make two calls, `sts:AssumeRole` and `sts:SetSourceIdentity`. Those calls target only the roles that belong to this setup, in the AWS account that holds the bucket, and the CloudFormation and Terraform setup files grant Anthropic's callers nothing further. From there, Anthropic's work in Amazon S3 and AWS KMS runs as the setup's roles. These roles are principals in the firm's own AWS account, so the engineer finds their permissions by reading each role's full policy in the setup file.